`GET /v1/files?scope_id=...` is the Files API request that lists the files produced by a Claude Managed Agents session, meaning those the session wrote to `/mnt/session/outputs/`. The SDK form, in TypeScript-style syntax, takes the `scope_id` filter and passes the `managed-agents-2026-04-01` beta on the same call:

```ts
client.beta.files.list({ scope_id, betas: ["managed-agents-2026-04-01"] })
```

When `scope_id` is left out, the response covers all files uploaded to the account instead of one session's output.